A research lab's dashboard shows several helper agents working at once, and their tool results all land in one jumbled list. The developer wants a column for each helper. In the TypeScript Agent SDK, a user message that a subagent produces, such as the `tool_result` for one of its own tool calls, is an `SDKUserMessage` carrying `agent_id`. The field identifies the subagent and is absent on main-thread messages.

```typescript
if (message.type === "user" && "agent_id" in message && message.agent_id) {
  console.log("from subagent", message.agent_id);
}
```

The value equals the `task_id` on that subagent's `task_started` and other task events, and it stays unchanged when the subagent is resumed. For a nested subagent, it names the nested one and not the subagent that spawned it. The `agent_id` field requires Agent SDK v0.3.292 or later.